A network engineer wants his team's Claude traffic to go to a different address. He sets `ANTHROPIC_BASE_URL`, runs `ant`, the official Claude Platform CLI, and sees no change. One teammate works through Google Cloud and another through AWS.

On those platforms `ant` ignores both `--base-url` and `ANTHROPIC_BASE_URL`. It sends Google credentials only to the Google Cloud gateway and AWS credentials only to the Claude Platform on AWS gateway. Each gateway URL has an override of its own:

- For Claude Models on Google Cloud (Anthropic managed), use `--google-cloud-base-url` or `ANTHROPIC_GOOGLE_CLOUD_BASE_URL`.
- For Claude Platform on AWS, use `--aws-base-url` or `ANTHROPIC_AWS_BASE_URL`.

He gives each teammate the variable that matches their platform:

```sh
export ANTHROPIC_GOOGLE_CLOUD_BASE_URL=...
export ANTHROPIC_AWS_BASE_URL=...
```